Writing a Claude agent with tools in Rust means managing the cycle yourself: your code handles Claude's tool calls, returns the tool results and maintains the conversation. This approach is called the manual loop. It is the route for Rust because the beta tool runner, which automates those steps in languages such as Python and Go, is absent from the Rust SDK in both streaming and non-streaming form.